**As I understand it, once someone is an Owner in Claude Enterprise, custom roles can't limit their models or connectors. So it's full admin or controlled access, never both?**

The first half is true: Owners get permissions directly from the Owner role and skip custom roles. But you no longer have to choose. The Owner access permission (beta) gives a custom role all the admin permissions of an Owner. A user holding that role has full admin access, while their capabilities, connectors, and models are still governed by the custom roles assigned to their groups.

Owner access matches the Owner role, not the Primary Owner role. It applies only to users whose role is set to "Custom" and who belong to a group assigned to the role.